**Q: I'm new to legal tech, so forgive the basic question. If I use Legora to review a contract, what do I get back?**

According to Legora's listing on the Claude Marketplace, you get a prioritized list of issues to address. The contract review capability identifies deviations from standard terms, meaning places where the contract departs from those terms. The listing's own wording is: "Identify deviations from standard terms and get a prioritized list of issues to address." Legora is a legal work platform powered by Claude, and contract review is one of four uses its listing names, together with legal research, due diligence and drafting.